**`assistant_content(response)` in the Ruby MCP client**

`assistant_content` is a private helper in the Ruby client of the Model Context Protocol (MCP) "Build an MCP client" tutorial. It takes a Claude response from the Anthropic Ruby SDK and turns each content block into request parameters, so the assistant turn can be replayed in the next API call. Four block classes under `Anthropic::Models` are handled:

```ruby
def assistant_content(response)
  response.content.filter_map do |block|
    case block
    when Anthropic::Models::TextBlock
      { type: "text", text: block.text }
    when Anthropic::Models::ToolUseBlock
      { type: "tool_use", id: block.id, name: block.name, input: block.input }
    when Anthropic::Models::ThinkingBlock
      { type: "thinking", thinking: block.thinking, signature: block.signature }
    when Anthropic::Models::RedactedThinkingBlock
      { type: "redacted_thinking", data: block.data }
    end
  end
end
```